**Decision guide: create, import or replace an `anthropic_workspace_member`**

In the Anthropic Terraform provider, which is public beta software, `anthropic_workspace_member` ties a User to a Workspace. The right action depends on the state of that membership.

**The user is being added to a Workspace.** Declare the resource. Anthropic's documented example takes its `workspace_id` from an `anthropic_workspace` resource, writes `user_id` as a literal placeholder string starting with `user_`, and grants the admin role:

```terraform
resource "anthropic_workspace_member" "example_workspace_member" {
  workspace_id   = anthropic_workspace.example_workspace.id
  user_id        = "user_01WxYzAbCdEfGhJkMnPqRsTu"
  workspace_role = "workspace_admin"
}
```

**The membership already exists.** Bring it in with the `terraform import` command. The membership is identified by two IDs joined with a slash, the workspace ID before it and the user ID after it:

```shell
terraform import anthropic_workspace_member.example_workspace_member '<workspace_id>/<user_id>'
```

**A different user should hold the membership.** Editing `user_id`, the ID of the User, is not an in-place update. The resource is destroyed and then re-created, which the provider's reference calls replacement.

**The user should be in a different Workspace.** Expect the same outcome. `workspace_id`, the ID of the Workspace, also cannot be updated in place, and a changed value replaces the resource. In the example above, the value comes from `anthropic_workspace.example_workspace.id`, so redirecting that line to another Workspace's ID counts as such a change.

The two arguments that force replacement, `workspace_id` and `user_id`, are the same two values that make up the import ID.